An overeager cleanup script at a property management company removed a whole folder from the server that connects Claude to work orders. The certificate is also due for renewal, and Docker answers with `bind source path does not exist`.

The missing folder is `data/` in the Docker Compose deployment directory of the company's Claude Enterprise MCP tunnel. Docker can report that message when all of `data/` was lost. In that situation, creating the data directory again comes first, ahead of any step to renew the server certificate.

Once the directory is back, the path depends on the install. If the setup component issues the certificate, renewal runs on the first host, after setup is run again if its last run failed. An added host doesn't renew and copies the certificate from the first host. A company that issues its own certificate renews it itself.